**`allowedProviders` and the Bedrock address resume error**

`allowedProviders` is a provider list in an SSH host's managed settings. When Claude Desktop fails to resume a session with `Resumed sessions need Amazon Bedrock's own address, which isn't set on the host.`, administrators should not widen this list unless a new session fails too. If a new session does fail, add the provider in use to `allowedProviders`, and add no provider other than `bedrock` and `mantle`.